**Procedure for the "Run it twice" exercise in Claude**

The "Run it twice" exercise in AI Fluency for Scientists (beta), a Claude Academy course, repeats a personal benchmark in Claude as follows:

1. Start a new chat, so that nothing said earlier affects the result. If memory is on, turn it off for this chat only, before sending the first message. Run the benchmark.
2. Start a second new chat, so that Claude can't reread its first answers. Turn memory off in the same way, then send the same prompt.